Four topics make up the walkthrough in the Claude for commerce backend guide: identity and credentials, ordered flows, checkout hand-off, and products with options. The guide is found in the blueprint's GitHub repository, https://github.com/anthropics/commerce-agents. Its readers are developers who adapt this open-source shopping and merchant agent blueprint by hand, which involves implementing the backend interface, the layer through which an agent reaches your systems, over their own services.